**Reviewing people before they join a Claude organization**

An admin who wants to vet each newcomer to a Claude Team or Enterprise organization shouldn't hand out the invite link. Joins by link generally bypass the new member approval setting, with exceptions only for university email addresses on some plans and for organizations at their seat limit. When review has to come before membership, the right tool is an individual email invitation for each person.